**One lookup, two audiences**

At a trucking firm, dispatchers ask Claude for Desktop about weather warnings, while an internal map app needs the same warnings as data. Mei-Lin, the developer, was about to write two versions of the same lookup: one that prints sentences and one that returns JSON.

A single Model Context Protocol (MCP) tool can serve both. With the Python MCP SDK (2.4.0 or higher, Python 3.11 or higher), the tool returns a `CallToolResult` with two parts. `content` is a list holding a `TextContent` with `type="text"` and the readable text for the language model. `structured_content` holds the same data as JSON that matches the tool's output schema, for applications to use directly. She produces it by calling `model_dump(mode="json")` on her Pydantic object, here named `alerts`, while `text` is the string she formatted.

```python
from mcp.types import CallToolResult, TextContent

return CallToolResult(
    content=[TextContent(type="text", text=text)],
    structured_content=alerts.model_dump(mode="json"),
)
```